**Q: I've got about a dozen internal functions I'd like to expose to my Claude Managed Agents agent. Any advice on designing them before I wire everything up?**

The `cma-primitives.md` inventory in the `anthropics/launch-your-agent` GitHub repository lists four best practices for custom tools, which are the client-executed tools defined with a `name`, `description` and `input_schema`:

- Write very detailed descriptions.
- Consolidate related operations under one tool with an `action` parameter.
- Namespace the tool names.
- Return only high-signal output.

For a dozen functions, the second point shapes the design. If several of them create, update and look up the same kind of record, the inventory's advice is to define a single tool and let `action` select the operation.